Claude Models on Google Cloud (Google managed) offers vision, meaning image input, for all models through the Messages API. Images have to be sent as base64 sources, which rules out URL references and Files API `file_id` values. The platform's request size limit is also lower than the one on the Claude API.